**With Enterprise Frontier Safeguards, Anthropic still holds the stored prompts on its side, correct? And I assume it's generally available by now.**

Both assumptions need correcting. Under Enterprise Frontier Safeguards (EFS), stored prompts and responses are kept in a cloud account that belongs to your organization. EFS is also still in beta.

It's available under the agreement that your organization has with Anthropic. Examples of such terms are the Internal use only terms, the Commercial Terms of Service (https://www.anthropic.com/legal/commercial-terms), and the Service Specific Terms (https://www.anthropic.com/legal/service-specific-terms).